**Adding several components at once as a user**

Skills, hooks, slash commands, sub-agents, and MCP servers can all travel together in one package in Claude Desktop on third-party (3P). That package is a plugin. Users may add plugins themselves, either by installing one or by uploading one, unless their administrator has restricted user extensions. Both actions take place on the app's **Plugins** page.